**Q: Our support bot on the Claude API has tools for billing, shipping, returns, accounts and more, about 30 in total. A typical turn touches one or two. Is there a feature aimed at that?**

Yes, tool search. It cuts down the tool definitions that are loaded into Claude's context upfront, so Claude looks tools up on demand instead of carrying every schema from the start.

Tool search fits when two conditions hold: the agent has many tools, meaning 10 or more, and most of them aren't needed every turn. Your bot meets both, since 30 tools is well past that mark and most sit unused on a given turn. Expect a small amount of added latency, because looking up a tool takes one extra turn.